Mariana runs a five-person marketing team that does all of its coordination in Slack. Whenever she wants AI help with a launch checklist, she copies the discussion into a separate chat window, gets an answer, and pastes it back into the thread. She would like the assistant to be where the conversation already happens.

Claude Tag fits this need. It brings Claude into a team's Slack workspace, so Claude is present in the same place as the people doing the work. Once Claude Tag is in the workspace, Mariana or any teammate hands Claude a job by tagging Claude in Slack and describing the task. For the launch checklist, she tags Claude in Slack and writes what she wants done, which replaces her habit of copying text out to another window and back.